Obtaining the ID and latest version ID of a new custom skill (a self-authored `SKILL.md` directory) for Claude Managed Agents (beta) takes one call in Python:

```python
import anthropic
from anthropic.lib import files_from_dir

client = anthropic.Anthropic()
skill = client.skills.create(files=files_from_dir("example_skill"))
print(skill.id, skill.latest_version_id)
```

Here `example_skill` is the local directory, and the two values are read as `skill.id` and `skill.latest_version_id`. The Skills API, which Amazon Bedrock agents do not use for skills, is reached through the SDK method `client.skills.create`.